**A text search that misses the parameter**

A team with PHP and C# services searches its repositories for `budget_tokens` ahead of an upgrade to Claude 4.7 and finds nothing, yet the thinking parameter may still be in use. The Claude API SDKs spell it by language: PHP and Java code writes `budgetTokens`, while C# and Go code writes `BudgetTokens`. A request that carries it to Claude 4.7 or a later model gets a 400 error whichever SDK sent it, so the search should cover all three spellings. Adaptive thinking, with effort setting the depth, replaces it.